# Why the host is missing from some Claude API spans

When a request reaches Claude through a cloud platform like Claude Platform on AWS, the OpenTelemetry span that the Claude API emits has no host, port or complete URL. On other request spans these are recorded as `server.address`, `server.port` (the default port of the scheme if the URL names none) and `url.full`. The scheme is recorded in `url.scheme` and the path in `url.path`. Query parameters appear only if the endpoint defines them, in `url.query`, which is left off when there are none.